**My app answers questions about things that happened in spring 2026. Which Claude models' own knowledge reaches that far?**

Look at the reliable knowledge cutoff, the date through which a model's knowledge is most extensive and reliable:

| Model | Reliable knowledge cutoff |
| :---- | :---- |
| Claude Fable 5 | January 2026 |
| Claude Fable 5.2 | June 2026 |
| Claude Haiku 5.5 | June 2026 |
| Claude Opus 5.6 | October 2026 |
| Claude Sonnet 5.6 | October 2026 |

Claude Fable 5 stops short of spring 2026, and its training data cutoff is also January 2026. The other four have later cutoffs, with Claude Opus 5.6 and Claude Sonnet 5.6 reaching furthest.